**Q: I'd like our pipeline to drop a starter plugin into each new hire's personal marketplace. Where can the Claude Enterprise Plugins API actually upload to?**

The API uploads only to a marketplace that is both organization-owned and `manual`, meaning its plugins are uploaded rather than synchronized from Git. A member's personal `manual` marketplace takes uploads in claude.ai, so your pipeline cannot place files there. Upload the starter plugin to an organization marketplace instead, with `POST /v1/organizations/plugins` and an Enterprise Admin API key that has `write:plugins`. If the request names no marketplace, the plugin goes to your organization's library marketplace, an organization-owned `manual` marketplace that is created the first time something is uploaded to it. The plugin's installation settings then determine who can use it.